**Short steps or full documentation in an Agent Skill?**

**Q:** Writing my first Agent Skill. Should it read like a complete manual or like a quick walkthrough?

**A:** Go with the walkthrough. Concise, stepwise guidance paired with a working example tends to outperform exhaustive documentation in an Agent Skill. Write the steps in `SKILL.md`, the skill's main instruction file, and show one example that actually works.

Watch for the moment when you start listing every edge case. That is the point to stop and ask whether most of those cases would be better handled by the agent's own judgment. Some may still deserve a line in the skill, but you don't need to spell them all out by default.